Before a Claude Managed Agents session can fill in `environment_id`, some code has to obtain an `env_...` ID. For a cloud environment with limited networking that allows package managers and MCP servers, the description is a small dictionary. Handing it over as `config`, along with a `name`, to the Python method `client.beta.environments.create` yields the environment and its ID.

```python
cloud_config = {
    "type": "cloud",
    "networking": {
        "type": "limited",
        "allow_package_managers": True,
        "allow_mcp_servers": True,
    },
}
environment = client.beta.environments.create(name="review-env", config=cloud_config)
```